The Readwise plugin for Claude has two tools for exporting Reader documents. One is `reader_export_documents`, which performs the export. The other is `reader_get_export_documents_status`, which checks an export's status. They are the last two entries in the tool list on the plugin's Claude marketplace page, and both use the `reader_` prefix shared by the plugin's Reader tools.